**What has to be in the request to get a summary back?**

*Minimum ingredients, please. Parameter name, value, header.*

On-demand compaction, the beta Claude API feature that summarizes a conversation when you ask, takes three things:

1. The conversation as it currently stands, in `messages`.
2. The parameter `"compaction": {"type": "summarize"}`.
3. The beta header value `compact-2026-09-04`.

The request body looks like this, with the header sent alongside it:

```json
{
  "model": "claude-opus-5-6",
  "max_tokens": 16000,
  "messages": [
    {"role": "user", "content": "Help me plan a three-day hiking trip."},
    {"role": "assistant", "content": "Start by choosing a region and a daily distance."}
  ],
  "compaction": {"type": "summarize"}
}
```

If the conversation uses a system prompt or tools, include the same ones here. Keep sending the header on every later request that carries the signed `compaction` block you get back.